**An agent that looks up twenty orders one by one**

Picture an agent that fetches twenty order records in sequence just to report a total. Every record enters Claude's context, Claude stops to reason after each one, and the wait and the token count climb with each lookup, although most of those records are useless once they have been counted. This accumulation is the cost of standard tool use on the Claude API, where a tool call is a full round trip of call, result, reasoning and next call.